# Troubleshooting: a Claude Code setting seems ignored in Claude Desktop

These entries cover local sessions in the Code tab of Claude Desktop. In each one the setting is behaving as designed: the Code tab replaces the terminal interface, and the key keeps working in the terminal.

**A `!` command ran in an unexpected shell.** The app picks the shell, not `defaultShell`. It uses PowerShell on Windows and the user's login shell on macOS and Linux.

**Claude replied to a `!` command's output.** It does so for any value of `respondToBashCommands`.

**The `@` file picker doesn't match our configuration.** The picker assembles its file list itself. The command in `fileSuggestion` isn't run, and `respectGitignore` isn't read.

**Bypass permissions mode still asks for confirmation.** That confirmation belongs to the Code tab, and `skipDangerousModePermissionPrompt` doesn't skip it.

**Our message is missing from the plugin install warning.** The warning that users see when installing a plugin leaves out the text set in `pluginTrustMessage`.

**The session's worktree doesn't reflect our worktree settings.** When the Code tab creates a worktree for a session, it doesn't use `worktree.baseRef`, `worktree.sparsePaths` or `worktree.symlinkDirectories`.

**Pull request links don't follow our template.** They use the pull request's own URL, and `prUrlTemplate` isn't applied.

**The transcript view differs between users.** `verbose` and `viewMode` don't decide it. Each user sets the view under **Transcript view** in the session menu.